**Q: My long Claude responses get cut off at `max_tokens`. Is there a built-in way to pick up where the response stopped?**

Yes. Resumable Messages, an optional beta feature of the Claude Messages API, lets you resume a turn that paused. Its beta header is `resumption-2026-10-08`. A request that enables it can pause with or without streaming, at `max_tokens` or at the server timeout.

The paused response keeps its finished blocks in `content` and tells you whether you can resume in `stop_details.resumption`:

```json
{"type": "available", "token": "..."}
```

Check for the type `available` specifically, since new types can be added. Supported models include `claude-opus-5-6`, `claude-sonnet-5-6` and `claude-haiku-5-5`. On Amazon Bedrock the beta isn't available in AWS GovCloud, and on `bedrock-runtime` it works through InvokeModel only, not Converse.